**Avoiding lost writes when two things edit the same memory**

*Our review tool reads a memory, edits it and saves it back. Meanwhile an agent session may be writing to the same Managed Agents memory store. How do we keep from wiping out its change?*

Attach a `precondition` to the save. Claude Managed Agents memory stores (public beta) support optimistic concurrency on `memories.update`, meaning the write succeeds only if the memory still matches what you read. This protects a read, modify, write-back cycle from clobbering a concurrent writer. Exactly one precondition type is supported, `content_sha256`, which compares the content hash you supply with the memory's current one. In the Python SDK, pass it as the `precondition` argument of `client.beta.memory_stores.memories.update`. A mismatch returns `409` with `memory_precondition_failed_error`.